**Our code review flagged a Claude Managed Agents `sessions.create` call for having no title and no metadata. Is the reviewer right that it's incomplete?**

The call is valid as long as it carries `agent` and `environment_id`. Those are the only required fields among the nine session creation parameters: `agent` identifies the pre-created agent to run, and `environment_id` names the environment, the template used to provision the container.

```ts
const session = await client.beta.sessions.create({
  agent: agent.id,
  environment_id: environmentId,
});
```

The remaining seven, `title`, `resources`, `initial_events`, `vault_ids`, `budget`, `async_tools` and `metadata`, are optional. Your reviewer would have a stronger point about some of the other omissions. `title` and `metadata` can be updated later, but `async_tools` and `vault_ids` are create-only, and a session created without a `budget` can never be given one.